When autonomous AI agents work as peers with no central supervisor, they still need some means of coordinating and sharing context. One means is a shared conversation thread, another is a stream of structured events, and a third is a central knowledge repository that every agent reads and writes. These correspond to group chat orchestration, event-driven coordination and blackboard architectures, the three variations of collaborative multi-agent systems listed in the architecture patterns chapter of Anthropic's "Building Effective AI Agents" guide.